**Credential ownership in limited sandboxes**

Every Claude credential belongs to an organization, and in Claude Managed Agents (beta, header `managed-agents-2026-04-01`) that ownership decides much of what code in a `limited` cloud sandbox has to stop doing. The Claude API rejects some calls from such sandboxes. Many of them are still accepted before December 14, 2026, so the calls should be moved out ahead of that date. API keys are not the only concern: Claude API access tokens and other Claude credentials can fail on the same calls.

The reference point is the *session's organization*, the one that runs the session. Its Organization ID appears in the Claude Console under Organization settings. For most keys, the owner is learned by calling the Claude API from outside the sandbox and reading the `anthropic-organization-id` response header. A value that differs from the session's ID marks another organization's key, unless that organization is on the trusted list.

Claude Code routine tokens, which code sends to a `/v1/claude_code/routines/` URL, must never be tested, since a valid request starts a run. Their owner is the claude.ai organization that owns the routine. Its ID is shown in claude.ai > Settings > Account after switching to it, or the routine's owner can supply it.

Two groups of calls have to move even while they still succeed: those using another organization's key, and those documented as failing with a key from any organization.

Trusting an organization shrinks only the first group. Its API keys and access tokens then work in your sandboxes as the session organization's do, though malicious sandbox code can send your data there, so trust belongs only with organizations that may have everything in the sandboxes. A routine token from a trusted organization still counts as another organization's key, and calls that trigger its routines still move.